`disableDeepLinkRegistration` is a boolean MDM key in Claude Desktop's managed configuration, the set of keys that administrators deploy by plist or registry. It disables handling of `claude://` deep links. Claude Desktop v1.6889.0 added the key on 2026-05-08, in the same release that introduced `inferenceGatewayOidc`, the object that describes a gateway SSO identity provider.